An IT administrator is reviewing what Claude will do first when a colleague asks it to adjust a plugin in the Cowork desktop app. She wants to know how Claude finds the files and whether it edits them straight away.

Anthropic's cowork-plugin-customizer skill, in the knowledge-work-plugins repository, answers both questions. It tells Claude to locate the plugin's source directory by searching the two mounted plugin folders by name:

```
find mnt/.local-plugins mnt/.plugins -type d -name "*<plugin-name>*"
```

Here `<plugin-name>` stands for the plugin being customized, `-type d` limits the results to directories, and the asterisks allow a partial match. Editing does not come next. The skill has Claude read the plugin's files to understand its structure before making any changes. If the search finds no plugin directory, Claude is told to abort, because the conversation is likely running in a remote container.